A backend developer named Tomasz has the address of his team's hosted ticket-lookup service and a token for it. He wants the service's tools available in his terminal coding sessions globally.

The service is a remote streamable-HTTP MCP server, and Tomasz works in Claude Code. The `build-mcp-server` skill in Anthropic's `mcp-server-dev` plugin gives the command for connecting one:

```bash
claude mcp add --transport http <name> <url>
```

Here `<name>` and `<url>` are placeholders for the server's name and address. Two optional flags cover the rest of what Tomasz needs. Adding `--scope user` makes the server global, and `--header "Authorization: Bearer ..."` supplies authentication, with his token in place of the dots:

```bash
claude mcp add --transport http <name> <url> --scope user --header "Authorization: Bearer ..."
```